**Q: Last time I tried, a `claude-cli://` link with a line break in the prompt got rejected. Are Claude Code deep links limited to one line?**

They used to reject line breaks, but that changed. Claude Code 2.1.91 (April 2, 2026) added support for multi-line prompts in `claude-cli://open?q=` deep links, where the `q` value holds the pre-filled prompt. Encoded newlines, written as `%0A`, were no longer rejected. A two-line prompt looks like this:

```
claude-cli://open?q=first%0Asecond
```

Length is a separate matter. Version 2.1.85 (March 26, 2026) had raised deep link queries to a maximum of 5,000 characters and added a "scroll to review" warning for long pre-filled prompts.